**HTTP retry logic never fires on flaky validations**

*My client retries on error statuses, yet temporary marketplace validation failures go straight through as final. What am I missing?*

Content problems in the Claude Enterprise Plugins API come back inside a successful response, so your retry decision has to read the report's codes. Eight of them mark transient conditions, where the identical request might succeed later:

```python
TRANSIENT = {
    "marketplace_host_rate_limited",
    "marketplace_host_server_error",
    "marketplace_host_timeout",
    "marketplace_host_unreachable",
    "marketplace_repo_access_denied",
    "marketplace_sync_transient_fetch_budget_exhausted",
    "marketplace_validate_network_error",
    "marketplace_validate_deadline_exceeded",  # usually
}
```

The last code in that Python set is usually transient but not always, so cap your attempts on it. Space the retries out as well, since `validate_repository` and `validate_archive` together allow 10 validations a minute for each organization.